**Would "never output `<thinking>` tags" fix the leaks I get from Claude Opus 5? Enabling thinking isn't an option for us, and tool calls sometimes arrive as plain text as well.**

Calling out those tags by name is less effective than a general rule, so avoid it. With thinking disabled on Claude Opus 5, one instruction mitigates both of your problems:

```text
When you use a tool, you may say a brief sentence first. If no tool can express what the user asked for, say so instead of guessing. Do not include internal or system XML tags in your response.
```

Its first sentence permits speaking before a tool call, the second offers an alternative to forcing a call when no tool fits, and the third bans internal tags generally.